**I heard the Attention connector for Claude exposes ten tools, including some for teams and reps as well as calls. Is that accurate, and what are the exact names?**

Yes, Attention's Claude marketplace listing shows ten tools, and several have team or rep in their names. In the listing's order, they are `search_calls`, `get_call_details`, `ask_attention`, `create_snippet`, `get_org_overview`, `get_scorecards`, `list_teams`, `get_team`, `get_team_members` and `list_reps`. Two names refer to calls (`search_calls` and `get_call_details`), three refer to teams (`list_teams`, `get_team` and `get_team_members`), and `list_reps` refers to reps. Attention is a connector for searching, analyzing and acting on sales conversations from Claude, and the listing says users do that work through natural language.